An aerospace parts supplier wants its Claude transcript loader to run for years with little maintenance. Today it looks up each app name in a fixed table and raises an error on a miss.

The loader reads sessions from the Compliance API for Claude Enterprise, where `product_surface` identifies the product a session came from. New product surfaces ship over time, so a handler should pass through values it does not recognize and ignore fields it does not expect. In Python:

```python
LABELS = {"cowork": "Cowork", "claude_code": "Claude Code"}

def to_row(session):
    surface = session.get("product_surface")  # string or None
    return {
        "id": session["id"],
        "product_surface": surface,
        "label": LABELS.get(surface, surface),
    }
```

An unknown value is stored unchanged and doubles as its own label. Only the needed fields are read, so additional ones cause no failure. A `null` value means the product was not recorded.